An app that shows users which address Claude is about to fetch can read it from the Claude Messages API stream. The opening `content_block_start` event says only that a `server_tool_use` block named `web_fetch` has begun, with an `id` such as `srvtoolu_xyz789`. The address follows in a `content_block_delta` event at the same `index`, as text like `{"url":"https://example.com/article"}`. That text sits in the `partial_json` field of an `input_json_delta`:

```sse
event: content_block_delta
data: {"type": "content_block_delta", "index": 1, "delta": {"type": "input_json_delta", "partial_json": "{\"url\":\"https://example.com/article\"}"}}
```